Hana, an engineering manager, is reviewing a proposal to add a second, slower scoring step to the company's internal document search. Her question is why a slower model should help when the existing search already ranks results. The Claude Cookbook guide "Enhancing RAG with contextual retrieval" (September 13, 2024) explains the logic behind this step, which is called reranking.

Initial retrieval methods, such as embeddings (semantic search) and BM25 (keyword search), are optimized for speed across millions of documents. Reranking models are slower but more accurate. Because a reranker receives only a smaller set of candidates that the fast search has already gathered, it can afford deeper analysis of each one.

The arrangement is a speed and accuracy trade-off that the guide says works well in practice. For Hana's team, the fast search would still cover the whole collection, and the slower model would examine only the shortlist.